**Ranking users by spend**

To see which users cost the most, a Claude Enterprise organization can read the ranked list from the legacy per-user cost report, using an API key with the `read:analytics` scope. A user shows up once unless time buckets (`bucket_width`) or dimensions (`group_by[]`) split that user's cost. Splitting by `cost_type` or `token_type` does not scatter the pieces, because they are ranked as a single unit and kept side by side. `order_by` picks the metric and `order` the direction. This ranked list is the `data` field of Get Per-User Cost, `GET /v1/organizations/analytics/user_cost_report`.